**Q: Do I have to learn a bunch of slash commands before the Salesforce Development plugin is useful in Claude Code? I'm guessing that's how you drive it.**

You don't. The plugin's listing says to describe what you want to build in natural language, with "no slash commands to memorize." It offers three example prompts to try in a Salesforce DX project:

- "Create an Apex service class to handle Account territory assignments"
- "Generate a custom object Project__c with fields for Name, Status, Due Date, and Owner"
- "Deploy my changes to the sandbox and run the tests"

The Salesforce Development plugin does include commands such as `/login`, `/org` and `/discover`, but building requests can be written as ordinary sentences.